A regional accounting firm moves offices twice in a year, and each time its bookkeeping assistant stops working on Monday morning. The firm restricts Claude access to known network addresses, so requests from the new office are blocked until someone adds the address by hand.

The Admin API on Claude Platform has IP allowlist endpoints for this job. They are in beta, under the header `anthropic-beta: admin-ip-allowlist-2026-10-22`. The firm's own network systems can read the organization's allowlist with `GET /v1/organizations/ip_allowlist` and replace it with `POST /v1/organizations/ip_allowlist`. A script can add the new office address, remove the ranges of the old office once they are no longer used, or just read the list to audit it. Each write replaces the whole list, so the script reads first and then sends every range that should remain.